**Can I catch `RefreshOnHoldError` and try again later?**

*Chatty question, sorry: our job runner catches exceptions and requeues. Is that okay for this one? It sounds temporary, like being put on hold on the phone.*

The name sounds gentle, but it means the customer's refresh token must not be sent again. `RefreshOnHoldError` comes from Anthropic's Python refresh sample for Linked billing, the Claude Platform OAuth beta feature in which a customer's own access token bills only that customer. Don't catch it in order to retry, because resending the token can end the customer's link. A replaced token arriving after 30 seconds revokes every token for that connection, and nothing can bill the customer until they link again.

Requeuing wouldn't help anyway, as later `refresh_connection()` calls for that customer raise the same error. If its `new_tokens` attribute is set, only the write failed, so store those tokens.